After an agent is deleted in Claude Managed Agents, its scheduled deployment is not archived on the spot; that happens at the next scheduled run. An unscheduled deployment in the same position gets no automatic archival at all. Had the agent been archived rather than deleted, the deployment would be archived because of it. The beta webhook that reports a deployment's archival, direct or caused by its agent, is `deployment.archived`.